SDKs, frameworks and gateways can each need an update for Claude Opus 5.6 (`claude-opus-5-6`). The model's SDK constant arrives with the latest SDK version, and when that version is a new major one, the application also migrates to API version `2026-10-21`. A framework or gateway matters if it adapts requests by model ID. Its release has to recognize the new ID; one that doesn't might refuse the ID or pass along settings that Claude Opus 5.6 rejects.